**Q: I'm a business analyst, not a modeler. What forecasting approaches does the statistical-analysis skill in Anthropic's Data Analyst plugin offer someone like me?**

You are the intended audience, since the skill frames its forecasting methods as straightforward ones for business analysts rather than data scientists. It offers four.

The naive forecast sets tomorrow equal to today and serves as a baseline. The seasonal naive forecast sets tomorrow equal to the same day last week or last year. A linear trend fits a line to historical data, and the statistical-analysis skill limits it to clearly linear trends. The moving average forecast takes the trailing average and uses it as the forecast.